A developer at an events company plans to start an agent session for each of 2,000 attendee requests in one burst, then poll all of them for progress. She wonders how fast she can go.

Claude Managed Agents applies API rate limits per organization. According to the `cma-primitives.md` inventory in Anthropic's `launch-your-agent` repository, refreshed on 2026-09-21, create endpoints allow 300 requests per minute and read endpoints allow 1,200 requests per minute. At 300 per minute, her 2,000 creates need about seven minutes, and her polling must stay within 1,200 reads per minute.

Since the limits are per organization, other teams' calls count toward the same numbers. Organization spend limits and tier rate limits also apply on top. The inventory says that the live public docs win if its contents drift.